**Q: Months ago I created an `ant` profile called `admin` against a different base URL. I'm reusing it for Anthropic's Admin API now. Does anything carry over that I should fix?**

The URL carries over. In the `ant` CLI, a profile that already exists keeps the base URL of its first login, so your old `admin` profile still has that earlier address. Set the URL on the profile explicitly, right after the `org:admin` login:

```bash
ant auth login --profile admin --scope "org:admin" --base-url https://api.anthropic.com
ant profile set base_url https://api.anthropic.com --profile admin
```

The environment is a separate matter from the profile. Run `unset ANTHROPIC_BASE_URL` before exporting the admin token, because a proxy or gateway named in that variable would otherwise receive the token.